The Analytics API and the Admin API give programmatic access to Claude Enterprise's analytics and cost controls, each with its own role. The Analytics API makes available the same usage and cost data that Claude Enterprise analytics presents. The Admin API lets admins script spend limits across many groups. Anthropic noted both when announcing its new analytics and cost controls for Enterprise admins.